Streaming is already on in a chess-coaching app built on the Claude API, yet players who ask why a move was bad stare at an empty bubble for several seconds. The developer suspects a buffering bug in her front end.

There may be no bug. When a Claude model thinks before it answers, a streamed response can open with seconds of nothing. What streams during that thinking phase is decided by the `display` field on the thinking configuration.

She should look at how `display` is set on her requests and pick what players get in the meantime: nothing readable, a readable summary of the thinking, or the short progress notes that some models write between tool calls. A summary is the option meant for a chat interface like hers, though on some models it arrives only when thinking ends. Accepted values and defaults need checking for the model she runs.